Last month a news-headline rewriter failed its eval on the cheaper Claude settings, so the team ruled them out. The prompt has since been tuned on the chosen model, and a developer wonders whether those failures still count.

They have expired. In a cost-reduction search, each cell is one pairing of model and effort level, and a verdict on a cell holds for the prompt it was tested with. Cleanup can make a previously failing cheaper cell viable.

After the prompt climb, the search therefore re-probes one cell "down-left". The developer chooses between two moves: the same model at one effort notch lower, or one model tier lower at the effort level that just passed. She runs the new prompt there once, and promotes that cell only if it passes below the current configuration's cost.